**`~/.claude/output-styles/` and `.claude/output-styles/`**

These two directories hold Claude Code output styles, the markdown files of saved instructions that change Claude's role, tone, and output format. `~/.claude/output-styles/` is the user-level location, and a style placed there is available in every project. `.claude/output-styles/` inside a repository is the project-level location, and a style placed there can be committed and shared with the team. The directory chosen when saving the file sets the style's scope.